Amara writes a sync tool for a media agency. After it grants a bot access to a workspace, it should store a record of what was granted, and she has been rebuilding that record from her own request data.

The response already contains it. The Claude API's beta Add Workspace To Service Account method (`POST /v1/organizations/service_accounts/{service_account_id}/workspaces`) returns a `BetaServiceAccountWorkspaceMember` object. A 200 response has this shape:

```json
{
  "created_by_actor_id": "created_by_actor_id",
  "implicit": true,
  "service_account_id": "service_account_id",
  "type": "service_account_workspace_member",
  "workspace_id": "workspace_id",
  "workspace_role": "workspace_admin"
}
```

The `type` is `"service_account_workspace_member"`. Real IDs are tagged: `service_account_id` looks like `svac_...` and `workspace_id` like `wrkspc_...`. Her parser must allow null for both `created_by_actor_id` and `implicit`.